**Q: Which situations count as close calls for privilege-log-review?**

The privilege-log-review skill in Anthropic's claude-for-legal litigation-legal plugin names several cases where the privilege designation is kept and flagged (✅ + ⚠️) for the attorney. One is in-house counsel doing both legal and business work, where the dominant-purpose call belongs to the attorney. Another is a third party on the communication, who may be within the privilege through common interest or as an agent, or whose presence may waive it. Documents that mix legal and business content raise the choice among partial redaction, full withholding and production. Pre-litigation work product is flagged because "reasonable contemplation of litigation" is fact-specific. Entries with an ambiguous history of later sharing are flagged with the waiver question.